`artifactsDesignSystemsEnabled: false` turns off design systems in Claude Desktop on third-party (3P) and leaves earlier work intact. Claude Desktop deletes nothing when the key is applied, and a conversation that already uses a design system, the brand and style templates for Design and Slides, keeps it. What changes is that **Settings > Design systems** is hidden and no default design system is applied. Version 19.9903.0 or later is required for the key.